Dispatchers at a regional courier still get route answers from Claude every morning, through a connection set up during an early trial. Their platform engineer takes that as proof that the company is cleared to move to the current release.

The working connection proves something narrower. An MCP tunnel created in claude.ai during the research preview keeps working, but research preview access doesn't carry over to MCP tunnels in Claude Enterprise.

To check, the engineer opens the tunnel's page in **Organization settings > Tunnels**. A **Beta** badge or a **Beta token** on that page means the organization has access. When neither appears, the next move is to ask the Anthropic account team for access to MCP tunnels and then look at the page again. The old tunnel goes on serving the dispatchers in the meantime.